**So in the mcp-builder TypeScript v2 example, extra fields from the upstream API get stripped before the tool returns anything. Correct?**

Correct. The MCP TypeScript SDK v2 example in Anthropic's mcp-builder skill fetches upstream data typed as `unknown` and runs it through a Zod schema. The search tool calls `UserPageSchema.parse(raw)` and the single-user tool calls `UserSchema.parse(raw)`. Parsing does two jobs: it validates the upstream data, and it drops fields that are outside the schema. The TypeScript type for a user is derived from the same schema with `z.infer`.

```typescript
const UserSchema = z.object({
  id: z.string(),
  name: z.string(),
  email: z.string(),
  team: z.string().optional(),
  active: z.boolean()
});

type User = z.infer<typeof UserSchema>;
```